Sending a prompt while resuming a paused `claude -p` session can cost you the pending tool call. When the hook still has no answer and postpones the call again, Claude replies to that prompt with no tool result, and the call doesn't run. The safe pattern in Claude Code is to keep resuming with no prompt until the `PreToolUse` hook settles on `"allow"` or `"deny"` in place of another `"defer"`.